**Telling a server-wide MCP default from a single-tool change**

A permission restriction on an MCP server can be changed for one tool or for the default that covers the whole server, and Anthropic's Compliance API reports both cases under the same activity type, `mcp_tool_policy_updated`. Code reading `GET /v1/compliance/activities` separates them by one value. An asterisk marks the server-wide default, while any other value is the name of the individual tool. The field holding that value is `tool_name`, so `"tool_name": "*"` identifies a change to the default.